The instructions for a bike-share company's rebalancing agent say "read `/data.csv`". Its developer has already uploaded the station counts from Ruby and holds the returned `file` object. What remains is making the counts appear at exactly that path when a run begins.

Claude Managed Agents handles this by mounting the file as a session resource. A session is a run of an existing agent in an environment, and `client.beta.sessions.create` in the Ruby SDK accepts a `resources` array. A file entry has three keys: `type: "file"`, the uploaded `file_id`, and the `mount_path` where it should appear.

```ruby
session = client.beta.sessions.create(
  agent: agent.id,
  environment_id: environment.id,
  async_tools: {type: "enabled"},
  resources: [
    {type: "file", file_id: file.id, mount_path: "/data.csv"}
  ]
)
```

The agent must already exist. Create it once during setup and reuse its stored ID rather than calling `agents.create` per request.